**I'm reviewing a draft from the initiating-coverage skill in anthropics/financial-services. The references are one flat list of plain-text URLs. That's acceptable as long as everything is cited, right?**

No. Task 5 (Report Assembly) of that skill tells Claude to organize the "Data Sources & References" appendix by category:

- SEC filings (10-K, 10-Q, DEF 14A, 8-K with EDGAR links)
- Earnings calls, with transcript links
- Company materials, such as investor presentations and press releases
- Industry reports (Gartner, Forrester, etc.)
- News articles

Plain-text URLs also break a rule that the skill marks as critical: every URL must be a clickable hyperlink. Each listed source needs a date as well, so check your draft for those too.